**Commas in `disallowedTools` lists**

`disallowedTools` is a Claude Code list of tool names that are not allowed. In version 2.1.359, released on January 5, 2027, these lists gained support for Chinese, Japanese and Arabic commas as separators between names. The example from the release uses such a comma between two tool names, `Write` and `Edit`:

```
Write，Edit
```